The Claude Mythos Preview refusal of disabled thinking is a 400 `invalid_request_error` from the Claude API. It comes back when a request contains `"thinking": {"type": "disabled"}`, and its full text is:

```text
"thinking.type.disabled" is not supported for this model. Thinking defaults to adaptive mode when not specified; use "thinking.type.enabled" with "budget_tokens" for extended thinking.
```

The message does three jobs. It rejects the off setting, it states that an unspecified `thinking` parameter yields adaptive mode, and it names `"enabled"` plus `budget_tokens` as the route to extended thinking. To reduce thinking, omit `thinking` and lower effort.